**Q: I've only ever thought of Claude connectors as a work thing. Can Claude hook into the apps I use in my personal life too, or is it all office software?**

It can. Anthropic announced in the Claude changelog, under the title "Fifteen everyday apps now connect to Claude," that connectors now reach apps people use outside work. A connector is the link between Claude and an outside service that you choose to connect. The changelog entry's summary names four of the apps directly, AllTrails, Instacart, Spotify and Uber, and says eleven more come with them, for fifteen in total. So the belief that Claude connectors stop at workplace tools is out of date: this release extended them to everyday consumer apps.